A small team runs a nightly job that reconciles invoices for a bookkeeping app. An agent does the work overnight, and each morning a script needs a plain log of everything that happened. Holding a live connection open for hours just to collect that log is unnecessary.

In Claude Managed Agents, a beta API, a session records its activity as events, and those events can be polled as a list instead of streamed. The Ruby SDK exposes the list through `client.beta.sessions.events.list`. Results come back in pages, and `auto_paging_each` walks across those pages, so the block runs once per event with no paging code from the developer.

```ruby
client.beta.sessions.events.list(session.id).auto_paging_each do |event|
  puts "#{event.type}: #{event.id}"
end
```

Each event carries a `type` and an `id`. In Ruby the `type` is a Symbol, so a filter compares against `:"agent.message"`, and a comparison with the string `"agent.message"` is the wrong form.